# Design note: a scheduled membership audit on the Admin API

**Goal.** Replace manual review of members in the Claude Console, which leaves no record and doesn't scale past a few teams, with a recurring job. The Admin API exposes organization controls as REST endpoints under `/v1/organizations`, and the same calls serve a notebook, a provisioning script, or a scheduled audit without changes. The job uses the Anthropic Python SDK, where `client` carries an admin credential.

**Confirm the target first.** An admin credential belongs to exactly one organization, and all later reads and writes go there. The job therefore starts with `retrieve()`, which calls `GET /v1/organizations/me`, and logs the name and id.

```python
org = client.beta.organization.retrieve()
print(org.name, org.id)

for inv in client.beta.organization.invites.list(limit=100):
    print(inv.email, inv.role, inv.status, f"{inv.invited_at:%Y-%m-%d}")

for user in client.beta.organization.users.list(limit=100):
    print(user.email, user.role)
```

**Invites.** `invites.list()` returns all of the organization's invites, each with its status, email, role, and `invited_at` time. An invite expires after 21 days. A pending one that should be withdrawn sooner is revoked with `client.beta.organization.invites.delete()`.

**Members.** Two write operations follow from the report. `client.beta.organization.users.update()` changes a member's organization role, and `client.beta.organization.users.remove()` offboards the member.

**Known limit.** The API can't remove admins. The job lists them in its report and leaves them out of the removal step.

**Possible extensions.** The Admin API also audits API keys and reads rate limits, so both checks can join the same scheduled run.